To learn what throughput a crossword-clue generator's Claude workspace really gets, its maintainer makes two calls, one for company-wide numbers and one for the workspace, then stitches them together by hand. A single Rate Limits API request can replace the pair. The workspace endpoint, `/v1/organizations/workspaces/{workspace_id}/rate_limits`, reports only the workspace's own overrides unless told otherwise. Adding the query parameter `include_inherited=true` brings in the values inherited from the organization as well. With the Python SDK and an Admin API key:

```python
import anthropic

client = anthropic.Anthropic()

rate_limits = client.organization.workspaces.rate_limits.list(
    "wrkspc_01JwQvzr7rXLA5AGx3HKfFUJ",
    include_inherited=True,
)

for entry in rate_limits:
    for limit in entry.limits:
        print(f"{limit.type}: {limit.value} ({limit.source.type})")
```

The parameter defaults to `false`, and a non-boolean value returns a 400 error. `source.type` prints `workspace` for an override and `organization` for an inherited value.